The `review-pr-ci` command in anthropics/claude-cookbooks attaches formatting guidelines to its review template. They say to keep the summary and actionable feedback visible, outside collapsed sections, and to place detailed analysis in the collapsed "Detailed Review" block to reduce noise. They also call for checkboxes in actionable feedback so authors can track what they've addressed. A checkbox item in the template looks like this:

```markdown
- [ ] `file.py:42` - Description of issue or required change
```